Dmitri is reviewing a colleague's Claude Code setup, where an LLM approves or rejects actions. The colleague's prompt ends with "answer yes or no," and Dmitri wants to know what form the answer must really take.

For a hook with `type: "prompt"`, the model that evaluates the prompt must respond with JSON containing these fields:

```json
{
  "ok": true | false,
  "reason": "Explanation for the decision",
  "impossible": true | false
}
```

`ok` carries the decision. `reason` explains it and is required whenever `ok` is `false`. `impossible` is optional: the model returns it together with `ok: false` when it judges that the condition can never be satisfied, and only prompt hooks on `Stop` and `SubagentStop` act on it. Dmitri replaces the "yes or no" line with an instruction to respond in this JSON form.